A furniture-rental startup wants one screen answering "how did this person get this plugin?" The developer subscribes to a single event type and finds that peer-to-peer sharing never shows up.

For Claude Enterprise organizations, plugin access reaches the Compliance API Activity Feed under different names. An installation setting controls who can use an organization-owned plugin, and setting or removing one emits `plugin_installation_preference_updated`. A share is a member giving others their own plugin. Shares given in claude.ai appear as `role_assignment_granted`, and shares withdrawn there appear as `role_assignment_revoked`.

The screen needs all three event types. It also needs a different lookup for the first: `plugin_installation_preference_updated` identifies the plugin by `name` and `marketplace_id`, not by `id`. Matching it to a Plugins API record means comparing that pair.